Spring.new's platform, which uses Claude on Google Cloud's Vertex AI to build applications from natural language prompts, has transparency features that show each development step. Anthropic's customer story says these features build user confidence. It also calls the visibility crucial for enterprise adoption, since it allows organizations to maintain security standards while empowering business users.